**What operations does the Claude API give me for managing skills themselves, as opposed to their versions?**

The beta Skills API of the Claude API has four skill-level endpoints. Two of them act on the collection of skills, and two act on one skill identified by its `skill_id` in the path:

```
POST    /v1/skills              Create Skill
GET     /v1/skills              List Skills
GET     /v1/skills/{skill_id}   Get Skill
DELETE  /v1/skills/{skill_id}   Delete Skill
```

Create Skill adds a skill, List Skills returns the skills, Get Skill fetches a single one, and Delete Skill removes a single one. Versions of a skill are handled by a separate group of endpoints that sit below `/v1/skills/{skill_id}/versions`.